**Q: My MCP server has a bunch of documents, and I'd love to let clients grab any one of them by ID. Do I really need a separate resource for every document?**

No. Model Context Protocol (MCP) servers have two main types of resources, which are read-only data exposed at a URI, and the second type covers your case.

- **Direct resources** have static URIs with no parameters, such as `docs://documents`.
- **Templated resources** include parameters in their URIs, such as `docs://documents/{doc_id}`.

One templated resource at `docs://documents/{doc_id}` can serve whichever document the client names in place of `{doc_id}`. A direct resource works well beside it: `docs://documents` always points to the same thing, such as the list of available document IDs.